The Anthropic Terraform provider, which manages Claude Platform resources as code, is in beta. During the beta, both its resource types and the arguments those resources accept can change. A team that commits its Terraform lock file decides for itself when to adopt such changes, which matters for any configuration that depends on the current names and arguments.